**Briefing: Google Ads Optimizer - Automations.app**

Google Ads Optimizer - Automations.app is a plugin listed in the Claude marketplace and made by Automations.app. Its listing gives it three jobs: auditing Google Ads campaigns, validating conversion tracking, and prioritizing profitable improvements. It does this work from exports or from authorized read-only reports.

*Contents.* The plugin includes 10 skills, which the listing describes as instruction-only. One of them, `google-ads-audit`, takes the account-level view. It covers two situations: running a Google Ads audit, and triaging a performance drop that affects the whole account. The skill also prioritizes fixes across campaigns, so its scope extends beyond any single campaign.

*Placement.* The marketplace files the plugin under two categories, Marketing and APIs.

*Developer tier.* The listing carries the Verified tier. Verified plugins come from developers whose identity Anthropic has verified, and the developer in this case is Automations.app.

| Item | Value |
|---|---|
| Name | Google Ads Optimizer - Automations.app |
| Made by | Automations.app |
| Developer tier | Verified |
| Categories | Marketing, APIs |
| Skills | 10, instruction-only |
| Works from | Exports or authorized read-only reports |
| Account-wide skill | `google-ads-audit` |